A running-club app in Ruby lets Claude call a distance converter that understands exactly two directions. The developer wants the input to list those choices instead of accepting free text.

In the Anthropic Ruby SDK, a tool's input class inherits from `Anthropic::BaseModel`, and each field gets a name and a type, as in `required :lhs, Float`. A field with a fixed set of values uses `Anthropic::InputSchema::EnumOf`; a calculator would write `required :operator, Anthropic::InputSchema::EnumOf[:+, :-, :*, :/]` and branch with `case expr.operator` and `when :+`. The values are matched as symbols inside the tool's `call` method:

```ruby
class DistanceInput < Anthropic::BaseModel
  required :distance, Float
  required :target, Anthropic::InputSchema::EnumOf[:miles, :km]
end

class DistanceConverter < Anthropic::BaseTool
  input_schema DistanceInput

  def call(input)
    case input.target
    when :miles then input.distance / 1.609344
    when :km then input.distance * 1.609344
    else raise ArgumentError, "Unsupported target: #{input.target}"
    end
  end
end
```